A developer building a library catalog assistant currently tells Claude to write lines like "LOOKUP: author name" and pulls them out with a regular expression. The pattern breaks whenever the wording shifts.

A user-defined tool on the Claude API, meaning an operation whose schema and code she writes herself, gives her a structured request instead. Once the catalog search is in the request's `tools` array and Claude calls it, the API response contains a `tool_use` block holding the tool name and a JSON object of arguments.

Her application extracts those arguments and runs the operation, in this case a query against the catalog database. The output goes back to Claude in a `tool_result` block on the next request. That block travels in a user message, sent along with the original messages and the assistant's response.